The `status` skill in the legal-clinic plugin (Anthropic's anthropics/claude-for-legal repository) shows what it means by plain English through a pair of sentences in its client letter template. Under "What's happened," the template asks for wording like "We filed your answer with the court on [date]" and rejects wording like "The responsive pleading was submitted." The bracketed [date] is a placeholder for the actual filing date.